Priya, a junior associate at a seed fund, spends her mornings skimming tech news and pasting paragraphs into a notes file so she can answer partners' questions about startups. She wants a chatbot that answers like an investment analyst and draws on a pile of articles instead of her notes.

The Claude Cookbook tutorial "How to build a RAG system using Claude and MongoDB", written by Richmond Alake and published March 6, 2024, builds that kind of chatbot. RAG stands for retrieval-augmented generation: relevant text is retrieved from a database and handed to the model as context for its answer. The tutorial's chatbot is prompted to take on the role of a venture capital tech analyst. It is a naive RAG system, and a collection of tech news articles serves as its knowledge source. Priya can work through the tutorial's Python notebook as a starting point.